**The cache_control field in the Claude API**

`cache_control` is the field that turns a block into a prompt caching breakpoint, the point up to which Claude caches its processing work. Its value is set to `{"type": "ephemeral"}`. On a message, the field requires the longhand form, in which the content is written as an explicit text block. The shorthand form, where content is a plain string such as "Hi there!", offers no place to put the field.

```json
{
  "role": "user",
  "content": [
    {
      "type": "text",
      "text": "Hi there!",
      "cache_control": {"type": "ephemeral"}
    }
  ]
}
```